**One summary from Amplitude and Mixpanel together**

When growth figures live in Amplitude and engagement figures live in Mixpanel, a weekly update needs both in one place. A combined summary can carry sections marked by source, percentage changes from week to week, and a brief recap in prose, such as "New signups are up 14% week-over-week." Producing this kind of merged report from multiple analytics tools is something Claude in Chrome does. It is a browser extension that all paid plan users can install.